**Q: Square's connected. So contractor payments from Square will show up in my 1099 prep, right?**

They won't. According to the tax-season-organizer skill in Anthropic's small-business plugin, the Square connector holds no payments to external parties. Square payouts go to the owner's own bank, and contractor pay sits in Square Payroll, which the connector does not reach. Square does not simply vanish from the package, though. The skill tells Claude to name Square as a connected system with nothing to contribute to 1099 prep, rather than dropping it silently. It adds that the 1099-K note for Square applies to the business's own receipts.